An analyst collecting figures from a long parliamentary records page finds that her browser agent's description of the page is too large to come back whole, and the table she needs sits deep in the page.

The agent reads pages with `read_page`, a browser tool in the Claude Platform's beta Messages API that returns a structured accessibility tree. Its output is capped at 50,000 characters. When a read exceeds that cap, there are two ways to narrow it. The `ref` parameter limits the read to the subtree under one element reference, and a smaller `depth` cuts how many levels of the tree are returned, down from the default of 15. With a reference for the table, she can combine both in one input:

```json
{ "ref": "ref_7", "depth": 5 }
```